Which test orders deserve to stay? A florist's developer has 240 of them for a Claude-powered gift-card message writer. Plain birthday orders get full marks in every round, and orders with garbled instructions get zero every time.

Neither group helps her choose between prompts, because an eval case that always passes or always fails carries no information from one improvement round to the next. The Claude API skill's eval-building workflow finds the useful cases in the pilot, the first trial run of the eval. She ranks the pilot's cases on three signals:

- cross-rep score variance: how much the score moves across repetitions of one case
- distance from the median score
- judge disagreement, where a model does the grading

She keeps the top K. The full set still runs once on the baseline and once on the winning prompt.